# Decision guide: name, description or metadata for a Claude API memory store

A memory store in the Claude API is a workspace-scoped container for agent memories, mounted as a directory when attached to a Managed Agents session. The beta endpoint `POST /v1/memory_stores` accepts three body fields, and each has a different audience. Decide where a piece of information goes by asking who needs it.

**Should it label the store and shape its directory? Use `name`.** This required field is a human-readable string of 1 to 255 characters without control characters. Two stores in one workspace may share a name. The directory under `/mnt/memory/` is derived from it: letters are lowercased, and each run of characters that are not ASCII letters or digits turns into a single hyphen. `Team Notes & FAQ` therefore yields the slug `team-notes-faq`. For the exact path, read `mount_path` on the session's memory store resource.

**Should the agent read it? Use `description`.** This optional free text, limited to 1,024 characters, says what the store contains. It is added to the agent's system prompt when the store is attached, so write it for the agent's benefit. A store without one returns an empty string in this field.

**Is it only for your application? Use `metadata`.** These optional string pairs are not shown to the agent, and they suit details such as which end user owns the store. A store holds up to 16 pairs, with keys of 1 to 64 characters and values of 512 characters or fewer. One limit affects design: lists cannot be filtered by metadata.

Guidance for the agent that is placed in `metadata` never reaches it; such text belongs in `description`.